Working out which sandbox configuration an earlier Claude Managed Agents (beta) session ran with depends on notes that the developer maintains. If packages or networking settings are edited often under the same environment ID, each edit should be logged by the team making it. The reason is that environments have no versioning, so there is no version number to tie a session to a configuration.